A courier app's security lead has updated the policy engine with the login server's new secure address and wonders whether the job is done. The company is upgrading self-hosted Claude Managed Agents from 0.17.0, and its `issuer_url` must leave `http://` for the new release to start.

The policy engine is one of four places outside the server where rules can match the issuer's URL. Add the HTTPS URL in each:

- Your own authorization service's rules and grants
- Rules on the `actor_iss` claim of agent tokens
- Rules on headers that you fill with `from: creator_issuer`
- Rules on `principal.issuer` in callback requests for short-lived tokens

A deny rule that you miss silently stops applying. Finish this sweep before changing the provider's `iss` claim and the running release's `issuer_url`. It applies to upgrades from 0.17.0 or earlier.